Amara's team runs a ticketing tool that already issues a short code for every support case. As product manager, she asks whether shared browsing sessions could use those codes in place of ones created by Zoom.

The Zoom Cobrowse SDK supports this through Bring Your Own PIN, abbreviated BYOP. The Cobrowse SDK features reference in the partner-built Zoom plugin for Claude, published in Anthropic's knowledge-work-plugins repository, describes BYOP as using your own PIN system instead of Zoom-generated PINs. It is configured in the `ZoomCobrowse` constructor through a `byop` object with two properties, `enabled` and `pin`:

```javascript
const cobrowse = new ZoomCobrowse({
  sdkKey: SDK_KEY,
  token: token,
  byop: {
    enabled: true,
    pin: 'YOUR_CUSTOM_PIN'
  }
});
```

`'YOUR_CUSTOM_PIN'` is a placeholder, so Amara's developers replace it with the code from their own system.